A Sales/BD tear sheet can be produced without creating `consensus.csv`, because that file serves only Equity Research readers. This follows from how the S&P Global plugin's tear-sheet skill treats its intermediate data files: not every audience type uses every one. Which query steps run is decided by the reference file for the audience, and files with no relevance to that audience can be left uncreated. The allowance is written into the skill's Intermediate File Rule in the anthropics/financial-services repository.